**Q: I've written my Kotlin MCP weather server. Is `./gradlew run` how I should start it everywhere?**

That command is for development. The Kotlin weather server from the Model Context Protocol (MCP) tutorial has a one-line entry point, which calls the function that creates the server, registers its tools and opens the stdio session:

```kotlin
fun main() = runMcpServer()
```

While developing, run it directly:

```bash
./gradlew run
```

For production use, build the shadow JAR (the project applies the `com.gradleup.shadow` Gradle plugin) and start it with `java`:

```bash
./gradlew build
java -jar build/libs/weather-all.jar
```

The project needs JDK 17 or higher. `weather-all.jar` is also the file that you point Claude for Desktop at when connecting the server.